An admin who doesn't want users of Claude Desktop on third-party (3P) to grant Claude a task-wide approval for design and deck changes can take away the **Allow for this task** option. Doing so has a second effect: in Code, the approval prompts show **Allow for this session** where they would otherwise show **Always allow**. Both changes come from one key, `mcpPersistentAlwaysAllowEnabled`, given the value `false`:

```json
{
  "mcpPersistentAlwaysAllowEnabled": false
}
```